A long genealogy record took too much time during the evaluation of a Claude-based family-history summarizer. The script's time limit cut it off, and the developer must decide what to write down for that case. Entering 0 looks simplest.

In an eval runner for a Claude app, a case that hits the per-case wall-clock ceiling (a hard cap on the case's total time) is failed and recorded as a timeout, not given a zero. No summary was ever graded, so a zero would score plumbing as a model failure, and in the score column it would be indistinguishable from a bad summary.

The attempt gets the failure class timeout and a line in the `errors.jsonl` sidecar instead of a row in `results.jsonl`. Because the case's slot in `results.jsonl` stays empty, resuming the run tries the genealogy record again.